Slower runs, a higher bill and often only a small improvement: that is what Claude Fable 5.2 and Claude Mythos 5.2 tend to deliver one step above `xhigh`. At that step the models optimize purely for capability and disregard what the tokens cost. It is worth selecting when you want to see the most the model can do, or for an uncommon task with no concern for time or tokens. The step is the `max` value of the effort parameter on Claude Platform.